Claude's Messages API sends prompts straight to a Claude model and returns the model's response. Anthropic offers it on its own Claude API and on six other platforms. Those six are Microsoft Foundry, Claude Platform on AWS, Amazon Bedrock, Amazon Bedrock (bedrock-runtime), Claude Models on Google Cloud (Google managed) and Claude Models on Google Cloud (Anthropic managed). That makes seven supported platforms in total, and the Messages API is marked stable on each one.